Before approving a change request, a platform manager at a publishing house wants the full list of what it switches off. The request asks to let editors' personally installed Claude Code plugins answer over the company's denied commands, and it describes only that one effect.

The request leaves something out. It refers to `allowModsToOverrideDenyRules`, an administrator option of `sec-default`, the mod built into Claude Code that guards an organization's policy from a person's plugins. Setting it lets those plugins answer over deny rules, other denies and asks on `tool.check`. It also lifts all of a second protection, called "The model's call waits for its check", which keeps a person's mod from carrying out the model's call before the permission check has allowed it.

The manager should therefore weigh both effects together, since one value in managed settings, the literal `true` under `cc-plugin-sec-default@builtin`, removes both holds.